**Q: We stream a lot through the Anthropic Java SDK and are on 3.16.0. Is there any performance reason to move to 3.17.0, or is it only new endpoints?**

There are performance reasons. Version 3.17.0 (2026-12-03) of the Anthropic Java SDK listed three client improvements: it parsed timestamps without throwing exceptions first, it sped up decoding of streamed events and other unions, and it sped up decoding of unions with many variants. The faster decoding of streamed events is the one that bears most directly on your workload.

The release also had two API features. It added the beta analytics list of projects in the new projects experience, and it added the `organization_url_fetch_disabled` error code.